**What must exist before the initiation report is written**

To produce `[Company]_Initiation_Report_[Date].docx`, Claude is first told to confirm five files left by earlier tasks. Task 1 supplies two of them, `[Company]_Research_Document_[Date].md` and `[Company]_Historical_Financials_[Date].xlsx`. Task 2 supplies `[Company]_Financial_Model_[Date].xlsx`, which also carries the Task 3 tabs. Task 3 adds `[Company]_Valuation_Analysis_[Date].md`, and Task 4 adds `[Company]_Charts_[Date].zip`. Checking that all five are present is Step 1 of the Task 5 report assembly workflow in the initiating-coverage skill, which Anthropic publishes in its anthropics/financial-services GitHub repository.